Tomás supports the computers at an architecture practice. He started writing Claude Desktop settings by hand in a text editor, lost track of which keys belong together, and has no idea whether his values are acceptable until something fails.

Claude Desktop has an in-app configuration window for this work. After turning on **Help → Troubleshooting → Enable Developer Mode**, he opens it with **Developer → Configure Third-Party Inference…**.

The window lists its sections in the left sidebar, and they are meant to be worked through in order. Each section maps to a group of configuration keys, so related settings appear together. The window also validates values as he enters them, which gives him feedback while he is building the configuration that he will later export as a profile for his devices.